**Before and after: a podcast transcript with Claude API citations**

A developer wants Claude's answers about a podcast episode to cite individual speaker turns. The first attempt sent the transcript as one inline plain text document, with the words in `data` under a `text` source:

```json
{
  "type": "document",
  "source": {"type": "text", "media_type": "text/plain",
             "data": "Host: Welcome. Today we cover bees. Guest: Thanks for having me."},
  "title": "Episode 12",
  "context": "Recorded interview",
  "citations": {"enabled": true}
}
```

That block is valid. The `title` and `context` fields are optional, and nothing in `context` is ever cited. The citations arrive with the type `char_location` and hold `cited_text`, `document_index`, `document_title`, `start_char_index` and `end_char_index`. The start counts from 0, the end is exclusive, and `cited_text` isn't counted toward output tokens. The drawback is that the API chunks plain text by sentence, so the developer must map character ranges back to turns.

Transcripts, lists, specially formatted material and cases needing more granular citations are what the custom content type is for. The revised block supplies one text block per turn, and the API adds no chunking of its own:

```json
{
  "type": "document",
  "source": {"type": "content", "content": [
    {"type": "text", "text": "Host: Welcome. Today we cover bees."},
    {"type": "text", "text": "Guest: Thanks for having me."}
  ]},
  "title": "Episode 12",
  "citations": {"enabled": true}
}
```

Citations now refer to block indices, so the host's turn is block 0 and the guest's is block 1. Block indices and character indices both begin at 0. If the show notes are later added as a PDF, their citations will use page numbers, which begin at 1.